**When published latency figures stop applying**

Before quoting an expected speedup for a prompt change on the Claude API, compare your setup with the one that produced the number. One case where this matters is the pair of changes that tell the model time matters and display elapsed time to it. Anthropic measured them with a particular placement in the conversation. An application that positions the clock differently cannot rely on those figures and needs its own timing to know the effect.